**Q: I'm new to decision records. When Anthropic's Engineering plugin writes one with `/architecture`, what goes at the very top?**

The Architecture Decision Record (ADR) template in the Engineering plugin's `/architecture` skill starts with a numbered title line and three fields:

```markdown
# ADR-[number]: [Title]

**Status:** Proposed | Accepted | Deprecated | Superseded
**Date:** [Date]
**Deciders:** [Who needs to sign off]
```

Status takes one of four values: Proposed, Accepted, Deprecated or Superseded. Date holds the date, and Deciders lists the people who need to sign off. The body of the record, beginning with its Context section, comes after this header. The plugin is published in Anthropic's anthropics/knowledge-work-plugins repository on GitHub.